**Q: We haven't announced our integration yet, and we don't have a docs site for it. Do we have to build one and make it public before submitting our MCP connector to Anthropic's directory?**

No on both counts. Public documentation is required by your publish date, not at the moment you submit. During review, you can share the docs privately with Anthropic, which lets you keep them unpublished while the submission is being checked.

A full documentation site isn't necessary either. A blog post or a help-center article is sufficient. Whichever form you choose, have it publicly available by the date the connector is published in Anthropic's directory.